**Administrator's decision guide: Claude Tag and gateway changes in Claude Code 2.1.275**

Claude Code 2.1.275, dated September 17, 2026, brought several options for people who administer Claude Tag or a Claude apps gateway. Match the situation to the change.

**An access bundle is needed in a channel that has guests.** An access bundle is configured in Claude Tag settings and has a Credentials tab. The release added attach conditions, which let an Owner make a bundle apply in channels with guests or in Slack Connect channels, in addition to member-only channels.

**A bundle needs AWS or Google Cloud monitoring credentials.** The Credentials tab in Claude Tag admin settings gained presets for Amazon CloudWatch, CloudWatch Logs, Amazon SNS, Google Cloud Monitoring and Cloud Logging.

**The Datadog account is on US3, AP1, AP2 or US1-FED.** Presets for those four sites were added. Plan around one restriction from the same release: new Datadog connections were limited to Datadog's read and query API routes.

**Developers need to know which account they signed in with.** Gateway sign-in started showing the account whenever the gateway names it. The developer confirms that account before the credential is saved and can check it later with `/status`.

**Signing out should close the gateway session too.** `/logout` was updated to do this for gateway sign-ins. The behavior depends on the gateway advertising token revocation.

**Telemetry from some machines has gone missing.** If those machines have `otelHeadersHelper` configured, ask their users to watch the start of a session. The release added a startup warning for a failing helper, so that a session silently exporting no telemetry gets noticed.